**Timeline: a desktop client for Claude Managed Agents wakes from sleep**

This sequence follows a TypeScript app whose laptop lid closes partway through a turn.

**14:02.** The app is reading the session's SSE stream when the machine sleeps and the connection is lost. The session goes on emitting events, and SSE cannot replay them later.

**14:20.** On wake, the stream throws. Neither a `session.status_terminated` event nor an idle event with a stop reason other than `requires_action` was seen, so the app runs its reconnect routine. It would do the same had the loop ended with no exception, because the server can close a quiet stream without an error.

**14:20, step one.** The app awaits `client.beta.sessions.events.stream(session.id)` and reads nothing from it yet. The open stream buffers server-side.

**Step two.** It iterates `client.beta.sessions.events.list(session.id)`, recording the ID of each processed event. The missing eighteen minutes are in this history, which contains three calls. One has a result already, so the app does not start it. The app's own record shows that it started the second before sleeping, so it does not start that one again. The third fits neither description, and the app answers it. (Sessions with async tools have separate reconnect guidance.)

**Step three.** The app consumes the buffered stream and skips its handler for IDs that it recorded.

**A variation.** Suppose the turn finishes while the history is loading. The closing `session.status_idle` event can then be in the history and arrive again on the live stream. The app still exits, because it tests for terminated and idle events on every live event that has an ID, seen or not. Had it used `continue` for seen IDs, it would skip that event and the loop would never end.